**What to configure before the first users start with Claude**

Before pilot users are recruited, a nonprofit's admins set up how staff get access to Claude and decide how data is retained and shared. In practice they finish user management, configure single sign-on (SSO), add SCIM user provisioning if the organization is on an Enterprise plan, and put data retention and sharing policies in place. The Claude for nonprofits admin guide groups this work under Phase 1, called Foundation.